**Your own firewall rule can keep sandboxes from starting**

A host firewall rule or network policy that you wrote may open an address that self-hosted Claude Managed Agents sandboxes on Kubernetes are supposed to be denied. The remedy is to leave sandboxes out of the rule. A similar failure arises when the network plugin doesn't enforce policy for the IP version in question, IPv6 included. Both cases commonly produce the same evidence in the sandbox's `worker` container: the line `refusing to start: this pod can still reach`, with the address after it.